Seeing the word `subscription` in a Claude Code Analytics API record does not mean the data comes from claude.ai plan sign-ins. When someone signs in to Claude Code with a Claude subscription plan such as Pro, Max, Team or Enterprise, that usage is attributed to their claude.ai organization and is not returned. Records cover just the usage authenticated against your Claude Console organization. The values `api` and `subscription` belong to `customer_type`, while `enterprise`, `team` and `null` (no subscription type) belong to `subscription_type`.